**Every Claude Tag apply now dies with `runner_pool_restricted`, and I only edited `instructions`. Did that edit at least get saved?**

No, nothing on that resource was saved. With the Claude Tag Terraform resources (beta, Claude Enterprise organizations only), an apply that would change or clear a restricted runner pool's ID fails with `runner_pool_restricted` and stores none of that resource's changes. The rule also covers a resource's first apply and an apply of `settings = {}`.

A likely cause is that an organization owner moved the channel or Slack workspace onto a restricted pool. From that point, each apply fails until `environment_id` names the pool. Set `environment_id` to the pool's `ccpool_` ID, then apply again to store your `instructions` edit.